# Briefing: Deals and Scheduled Meetings in Zoom Revenue Accelerator

**Subject.** Deal-related and scheduling operations of the Zoom Revenue Accelerator API (base URL `https://api.zoom.us/v2`), as listed by the partner-built Zoom plugin in anthropics/knowledge-work-plugins.

**Deals appear under two tags.** A tag is a named group of operations. The CRM tag includes `getCrmDeals` for reading CRM deals and `bulkImportDeals` for importing them in bulk, both at `/zra/crm/deals`. They belong to a family: `getCrmAccounts`, `getCrmContacts` and `getCrmLeads` read the other CRM objects, and `bulkImportAccounts`, `bulkImportContacts` and `bulkImportLeads` import them.

**The Deals tag is separate.** It has 8 operations, and four of them are current:

- `listAllDeals` lists deals through `GET /zra/deals`.
- `getDealDetail` gets deal information through `GET /zra/deals/{dealId}`.
- `geAllActivitiesFromDeal` gets deal activities through `GET /zra/deals/{dealId}/activities`.
- `DeleteActivityFromDeal` deletes an activity from the deal through `DELETE /zra/deals/{dealId}/activities`.

**Half of the Deals tag is deprecated.** The other four operations cover the same jobs under `/iq/deals` and are marked Deprecated: `listDealsDeprecated`, `getDealInfoDeprecated`, `getDealActivitiesDeprecated` and `DeleteActivityFromTheDealDeprecated`.

**Scheduled meetings have one endpoint.** The ScheduleMeetings tag consists of `GET /zra/scheduled`, which lists scheduled meetings.

**Spelling matters.** Two operation IDs are easy to mistype. The deal activities ID begins with `ge`, not `get`, giving `geAllActivitiesFromDeal`. The scheduled meetings ID is `Listallscheduledmeetings`, with a capital on the first letter only.